A deny rule in Claude Code, such as `Bash(git push *)`, can forbid steps that the `/ship` command takes: the commit, the push, or opening the pull request. If whoever set the rule agrees, take those steps yourself. A watch, which is Claude's ongoing work on the pull request from your session, needs `git commit` and `git push` as well. If the rule forbids one of those two, have it removed before you run `/ship` again.